**Inspecting and cleaning up Managed Agents sessions from a shell**

Checking which Claude Managed Agents sessions exist, or retiring old ones, is ops work that usually happens in a terminal instead of application code. For the paginated list reduced to ID, title, status and creation time, run `ant beta:sessions list --transform '{id,title,status,created_at}' --format jsonl`. One session is fetched with `ant beta:sessions retrieve --session-id "$SID"`, where `$SID` is its ID. Making it read-only takes `ant beta:sessions archive --session-id "$SID"`, and permanent removal takes `ant beta:sessions delete --session-id "$SID"`. These are beta commands of the `ant` CLI.